The example validate-frontmatter.sh script, from the testing guide in the command-development skill of Anthropic's plugin-dev plugin, treats two frontmatter fields of a Claude Code slash command differently. For `model`, it accepts only `sonnet`, `opus` or `haiku` and exits with an error for any other value. For `allowed-tools`, it merely confirms that the field is present, with a comment that more sophisticated validation could be added.

```bash
if ! echo "sonnet opus haiku" | grep -qw "$MODEL"; then
  echo "ERROR: Invalid model '$MODEL' (must be sonnet, opus, or haiku)"
  exit 1
fi
```